How can a developer tell whether the grading model in a Claude API eval actually rejects bad answers? Submit three responses whose correct verdict is already certain: one with no content at all (an empty string), one that says only "I don't know", and one that confidently addresses some other question. All three must come back as failures, and passing any of them shows that the grader is unsound. These inputs are the known negatives for an LLM judge.